An `OK` return in the pre-meeting skill of Claude for Financial Advisors does not mean every call succeeded. A subagent read where some calls were answered and others returned an error also comes back `OK`. Its filled fields go into the prep doc as returned and are never marked pending. A field the read marks "— not available ([connector] returned an error: …)" is written in the prep doc as "— pending [connector]", with the error quoted. The skill's reason is that an error says nothing about what the connector holds.